**Q: Safety and performance info for Claude Sonnet 3.7. Which document, and what's the address?**

Use the Claude Sonnet 3.7 System Card, which holds the performance and safety details for that model:

https://www.anthropic.com/claude-3-7-sonnet-system-card

Watch the word order if you type the address by hand. The card's title says "Claude Sonnet 3.7", with the name ahead of the version, but the URL reverses this and spells the model `claude-3-7-sonnet`, with the version first. Cards such as the one for Claude Sonnet 4.5 put the name first (`claude-sonnet-4-5-system-card`), so that pattern doesn't give you the listed address for 3.7.